**How does the Zoom plugin's replay example name and store the webhooks it captures?**

In the Node.js example from the testing guide of the Zoom plugin (a partner-built Claude plugin in Anthropic's knowledge-work-plugins repository), the `/webhook` POST route writes each request body to its own JSON file:

```javascript
const fs = require('fs');

app.post('/webhook', (req, res) => {
  const filename = `webhooks/${Date.now()}_${req.body.event}.json`;
  fs.writeFileSync(filename, JSON.stringify(req.body, null, 2));

  // Process normally...
});
```

The file goes into a `webhooks/` folder, and its name joins a timestamp from `Date.now()` to the event name taken from `req.body.event`. The body is serialized with `JSON.stringify(req.body, null, 2)`. Saving does not replace handling: after the write, the route goes on to process the event normally.